Scheduled tasks in Claude Cowork run when the person isn't watching, which limits the kind of work that should be scheduled. Don't schedule tasks that access sensitive files, send messages on your behalf, or make purchases. The same warning covers any other action that is difficult to undo.